**Comparison: three meanings of "many tool actions" in the Claude API**

"I need Claude to do several things with tools" can lead to three separate features on Claude Platform. They are easy to confuse because each involves more than one action.

| Feature | What it covers | What to watch |
| --- | --- | --- |
| Parallel Tool Use | Several tool calls in one response | Result-formatting rules |
| Programmatic Tool Calling (PTC) | A script that invokes tools from code | Whether it pays for the workload |
| Computer Use batch actions | One part of the `computer_toolset_20260801` setup | Migration from `computer_20251124` |

**Parallel Tool Use** applies when one response arrives carrying more than one tool call. The application returns the results, and the format of those results is governed by rules. Following them is what keeps parallel calls working. An application that does not want this behavior can disable parallel calls.

**PTC** fits when the calls should come from code. A script runs, and the tools are invoked from inside it, under a script execution model that belongs to this feature.

**Batch actions** belong to the Computer Use tool. They are one element of `computer_toolset_20260801`, alongside configs, member tools and the `toolset_name` on results. A project built on `computer_20251124` has migration steps available for moving to the toolset.

To choose, ask what the multiple actions are. Tool calls grouped in a response are a Parallel Tool Use matter. Tool calls issued by a script are PTC. Batched actions within Computer Use are part of the computer toolset.